**FAQ: new messages and notices in Claude Code 2.1.302**

Claude Code 2.1.302 (October 16, 2026) added or reworded several messages that users meet during ordinary work.

**Why do `/design-sync` and `/design-login` show a closing notice?**
The release added a notice to both commands saying that standalone Claude Design, at claude.ai/design, closes by December 14, 2026. The notice concerns the standalone product at that address.

**`/feedback` is turned off for me. Where does the message send me?**
When an organization's policy disables `/feedback`, Claude Code displays a message about it. Earlier versions named an organization admin as the place to turn. Version 2.1.302 rewrote the message to point to GitHub issues.

**A notice says an idle compaction happened. Can I stop that?**
Yes. Compaction condenses a conversation into a summary, and the idle kind got its own control in this release: the `Idle compaction` row in `/config`. The notices that follow an idle compaction were also updated to explain how to turn it off.

**If I disable idle compaction, can I reverse the choice?**
The same `/config` row does both jobs, turning idle compaction off or back on.

**I don't see any of this. What should I check?**
Run `claude --version`. All of these changes were introduced in 2.1.302, so an older installation lacks the `Idle compaction` row and the Claude Design notice.